Backend-to-backend OAuth calls are the requests that Anthropic's back end makes to your authorization server: `/token`, `/register` and the discovery documents. A source-IP allowlist that blocks them makes OAuth flows fail. An MCP tunnel on Claude Platform (research preview) can carry these calls, which spares you from allowlisting Anthropic's egress ranges. The browser-facing `/authorize` endpoint stays on the public hostname you already use.